**Q: From the leadership side, what did Brainlabs say it gained most from Claude, and what changed for its clients?**

For Dan Gilbert, Global CEO of the media agency Brainlabs, the biggest gains from the Claude Cowork rollout have been in the depth and consistency of the work itself. That shift showed up in SEO audits and in client reporting. "The strategists in the loop spend their hours on judgement, prioritization, and client strategy instead of mechanical assembly," Gilbert said. Anthropic's case study describes the effect on clients as a different service, not a faster one, with real-time coverage and expanded capability that wasn't possible before.